**How fast does Zingage resolve issues compared with human coordinators?**

Anthropic's case study gives two timing figures for Zingage, the home care agent platform that uses Claude as its reasoning layer. The first is average issue resolution, which it reports at under 5 minutes, down from 20–30 minutes of manual coordination. The second covers call-outs, when a caregiver reports being unable to work a scheduled shift: the case study cites under 40 minutes from the caregiver's call-out to a confirmed replacement. These measure different things, so the 5-minute average should not be read as the time needed to fill a shift.